**Q: Can an organization-level setting make Claude Opus 5.6 reject valid requests? I've stripped my payload to the minimum and still get 400s.**

It can. When an organization is set to zero data retention (ZDR), or to a retention period below 30 days, these models return a 400 on every request:

- Claude Opus 5.6, unless the organization is authorized
- Claude Fable 5, 5.1 and 5.2
- Claude Mythos 5, 5.1 and 5.2

In that case the payload is not the problem, and no edit to your messages or parameters will clear the error. Switch to a model without the retention requirement, such as Claude Opus 5.5:

```json
"model": "claude-opus-5-5"
```

The other route is for your organization to choose to turn retention on.